# How to sequence the identity work for a Claude Cowork rollout on Claude Enterprise

Claude Cowork is the Claude product to which users delegate multi-step knowledge work. On a Claude Enterprise plan, the technical setup (Phase 1 of a rollout) has an order: single sign-on (SSO) first, role-based access controls (RBAC) second, connectors third.

1. **Count seats.** Compare your seat allocation with the number of people you intend to provision through SCIM, the mechanism that provisions users from your identity provider (IdP). Seat count gates provisioning even on consumption-based billing. When SCIM tries to provision more users than you have seats, it fails silently and shows no error.
2. **Start the security review.** Build the review packet from the Anthropic Trust Center and the article "Use Claude Cowork safely". The review can run in parallel with the rest of Phase 1.
3. **Set up SSO and create IdP groups.** An existing Claude Enterprise organization confirms its SSO and SCIM configuration, and a new one completes the full identity setup. The groups must exist before RBAC is configured, since RBAC refers to groups and not to individual users. Only direct members sync, because nested IdP groups are not supported.
4. **Configure RBAC.** Until both SSO and RBAC are fully configured, do not enforce SSO and do not migrate anyone to custom roles.
5. **Enforce SSO after testing.** Wait until groups, mappings and RBAC roles are configured and tested. Early enforcement locks out everyone who isn't yet provisioned, and they can't get back in on their own. An Owner who can still sign in can usually turn off "Require SSO for Claude"; otherwise, contact Support.
6. **Configure connectors once RBAC is in place**, so that access controls are set before connectors go live.